An organization may decide that no engineer should launch Claude Code with permission prompts bypassed, even inside a dev container. Blocking `--dangerously-skip-permissions` entirely is done through managed settings, the policy layer that takes the highest precedence in Claude Code's settings hierarchy. The key to set is `permissions.disableBypassPermissionsMode`, and its value must be the string `"disable"`. To keep this policy out of the repository, where people with write access could edit it, deliver it through server-managed settings from the claude.ai admin console.